**Q: We haven't run setup yet, so none of the oncall skills will work, correct?**

A: They will work. The claude-tag-oncall plugin for @Claude Tag in Slack works standalone and is better after setup. Every skill first looks for the oncall memory that the setup skill `oncall-init` saves, which is one file for the workspace with one section per team. A skill uses whatever is there: channel naming patterns, rotation and services, which tools Claude can reach, runbooks and dashboards, and how the team runs incidents. With no oncall memory yet, Claude works from what the channel shows and offers setup once.